`/beacon-integrate` is the command included in the Riskified Beacon Integration plugin for Claude Code. It is the only item that the plugin's Claude marketplace listing shows under "What's included," where it is labeled as a command. The plugin as a whole provides Riskified developer tools and, according to its listing, automates the integration of beacon fraud detection into merchant storefronts.

```
/beacon-integrate
```